`tasks/update`, the write method of the Model Context Protocol (MCP) Tasks Extension in SEP-2663 (created 2026-04-27), answers with an acknowledgment alone. Its response embeds no `Task`, the object carrying a task's status, pending server-to-client requests and final result or error. To see what the update changed, the client calls `tasks/get` afterward. That adds one round-trip for each round of input, and the cost arises only when the task actually requires a client request. SEP-2663 is Final and preserved as a historical record; the current MCP specification governs.